An electrical contractor chasing his first federal job is skimming a long solicitation and cannot tell which requirements are wishes and which would get him thrown out.

The grant-rfp-writer skill in Anthropic's Small Business plugin has a go/no-go reference, its guide to deciding whether to bid, that gives a wording test. Requirements written with "shall," "must," or "will be required to" are disqualifiers, not preferences. It lists common ones that end bids:

- Past performance thresholds, such as "three contracts of similar scope within five years"
- Licensing
- Bonding: bid, performance and payment bond capacity at the stated amount
- Insurance types and limits
- Facility or personnel clearances, which have long lead times and are frequently fatal to a first-time bidder
- Named key personnel with stated credentials
- A DCAA-adequate accounting system, for some cost-reimbursement work
- Match or cost share, a cash requirement the organization has to actually have